Before a construction firm launches its bid-estimating assistant on Microsoft Foundry, the architect has to choose between the Anthropic-hosted and Azure-hosted options. The prototype uses Claude Opus 5.6 and reduces effort for routine line-item edits.

Hosting decides whether that model qualifies. The reduction is per-message effort, a Messages API beta (`mid-conversation-output-config-2026-07-01`) that reads a new level from `output_config.effort` on an empty `system` message, leaving the cached prefix matching.

- **Hosted on Anthropic:** ten models, namely Claude Fable 5.2 and 5.1, Mythos 5.2 and 5.1, Opus 5.6, 5.5 and 5, Sonnet 5.6 and 5.5, and Haiku 5.5.
- **Hosted on Azure:** five models, namely Claude Opus 5.5, Opus 5, Sonnet 5.6, Sonnet 5.5 and Haiku 5.5.

Azure hosting omits Opus 5.6 and every Fable and Mythos model. The firm can choose Anthropic hosting or switch to a model such as Opus 5.5.